`MerchantAgent`, imported from `merchant_agent_runtime` in Anthropic's `commerce-agents` repository, is constructed with a backend, a skills directory and a config. The `backend` argument is the deployment's own `MerchantBackend`, `skills_dir` points at `merchant-agent/skills`, and `config` is a `MerchantAgentConfig` carrying the brand name. Two more arguments are optional: `memory_store`, which takes a `commerce_common.memory.MemoryStore`, and `client`.

```python
from pathlib import Path

from merchant_agent import MerchantAgentConfig
from merchant_agent_runtime import MerchantAgent

agent = MerchantAgent(
    backend=your_backend,
    skills_dir=Path("merchant-agent/skills"),
    config=MerchantAgentConfig(brand_name="Your Store"),
    memory_store=your_store,   # optional
    client=your_client,        # optional
)
```